Analysis of New Relic telemetry from Claude is spread across ten separately named tools. Errors, logs and transactions map to `analyze_errors`, `analyze_entity_logs` and `analyze_transactions`. Metrics have `analyze_golden_metrics` and `analyze_kafka_metrics`, while deployments have `analyze_deployment_impact`. The remaining four are `analyze_service_dependencies`, `analyze_threads`, `analyze_trace_anomaly` and `analyze_github_newrelic_gaps`. Every one of these belongs to the New Relic connector offered in the Claude marketplace.